SEP-2567, "Sessionless MCP via Explicit State Handles", is a Final-status Model Context Protocol (MCP) proposal created on 2026-03-11. It removes protocol-level sessions, so it is a breaking change for any MCP server that relies on session state. No single migration fits every server. The path depends on the server's category: stdio servers with process-lifetime state, HTTP servers that use `Mcp-Session-Id`, servers that key telemetry on the session ID, proxies and gateways with sticky routing, and servers that bind auth artifacts to the session ID.